`/triage` is the command in the Customer Support plugin for Claude that categorizes and routes tickets. It corresponds to the plugin's triage function, which handles incoming tickets with structured categorization and priority assessment. Customer Support is available in the Claude marketplace, where it is described as a support co-pilot for a team.

```
/triage
```